The `__version__` attribute of four Python packages shows what an scvi-tools environment has installed. In the scvi-tools troubleshooting guide that ships with Anthropic's bio-research plugin, the check imports `scvi`, `scanpy` under the alias `sc`, `anndata` and `torch`, and then prints each package's version on its own labeled line:

```python
import scvi
import scanpy as sc
import anndata
import torch

print(f"scvi-tools: {scvi.__version__}")
print(f"scanpy: {sc.__version__}")
print(f"anndata: {anndata.__version__}")
print(f"torch: {torch.__version__}")
```